# Design note: streaming Claude's replies in a chat interface

**Problem.** Our support chat shows an empty reply area until the Claude API has finished generating the whole answer. Users experience that pause as slowness.

**Decision.** We will enable streaming. With streaming, the model starts sending its response back before the full output is complete. Users watch the text appear in real time, and this can significantly improve how responsive the application feels. The application can also handle output as it arrives, which lets us update the interface or carry out other tasks in parallel.

**What we will measure.** Latency is the time the model spends processing a prompt and generating an output, and there is more than one way to measure it.

| Metric | Definition | Our use |
|---|---|---|
| Time to first token (TTFT) | Time from sending the prompt until the model generates the response's first token | Primary metric, because it is particularly relevant to a streamed experience |
| Baseline latency | Time to process the prompt and generate the response, without considering input and output tokens per second | General indication of a model's speed |

**Factors to record with each measurement.** Model size, prompt complexity, and the infrastructure behind the model and the point of interaction can all affect latency. We will note which model and which prompt produced each number.

**Remaining options.** Streaming is one of three main approaches to reducing Claude's response latency. If the chat still feels slow, we can move to a faster model or trim prompt and output tokens.